**Our team wants a throwaway Rust prototype that calls the Claude API. Which shell commands take me from nothing to a project with the right crates?**

Three lines do it. Cargo creates the project, and then you add Anthropic's Rust SDK and the Tokio async runtime:

```bash
cargo new claude-quickstart && cd claude-quickstart
cargo add anthropic
cargo add tokio --features macros,rt-multi-thread
```

The SDK crate is named simply `anthropic`. Tokio is the second dependency, added with two features, `macros` and `rt-multi-thread`, and the starter program uses it by marking its async `main` function with `#[tokio::main]`. Once both crates are in place, replace the contents of `src/main.rs` with your Claude request and start it with `cargo run`.